**Exports before Claude Desktop 7.37095.0 and imported Code sessions**

An export from a version of Claude Desktop on third-party (3P) before 7.37095.0 leaves out a Code session that the import wizard or the automatic copy added, unless the user sent a message in that session afterward. The export's last screen doesn't list the omitted session. To move it, update the old device to 7.37095.0 or later, export again with a date range that covers the session, and import the new file on the new device.